Anthropic's Trust Center hosts the CMEK whitepaper at https://trust.anthropic.com/resources. CMEK stands for customer-managed encryption keys, the feature in which a key in your own key management service wraps the data keys that encrypt your stored data. The whitepaper is the place to consult for cryptographic standards related to the feature, FIPS being one example.